`budget`, the spending cap object on a Claude Managed Agents scheduled deployment (beta), follows update rules that differ from those of a session's budget. The field is accepted when the deployment is created and also when it is updated, so it is not create-only. Sending `budget: null` in an update clears the cap. A budget cleared this way can be added again in a later update.

```json
{"budget": null}
```